**If I turn off project sharing, do existing shares disappear?**

*Thinking of removing sharing from one of our Claude Enterprise custom roles. I expect that revokes whatever those people already shared?*

It doesn't. The Share projects capability in a Claude Enterprise custom role controls whether members can share projects with other users, groups, or the organization, and switching it off leaves existing shares unchanged. Note also that the new version of projects, which is in beta, can't be shared.

A second capability, Public projects, covers the ability to share projects with everyone in your organization. Both capabilities apply only to members whose role is set to "Custom."